An explicit fallback is required when wrapper feature parity is incomplete, according to one of the Unity scenarios in the video-sdk skill of the partner-built Zoom plugin for Claude (GitHub repository anthropics/knowledge-work-plugins). The scenario in question covers Zoom Video SDK session media being integrated with custom rendering pipelines. It is marked as experimental in its own title, "Experimental mixed-reality collaboration".